**Q: Can I name my Claude Code mod's command something like `deploy:staging` or `my tool`? I figured any string would do.**

Neither name fits the rule. Names may use only letters, digits, `_`, and `-`, and may be up to 64 characters long. A colon or a space isn't in that set, so use `deploy-staging` or `my_tool` instead.

The same rule covers all of these in a mod:

- command names
- tool names
- subagent type names
- pane names
- the `id` of a placed row, meaning a row from `$.ui.place`
- the `scene` of a backdrop

If you build any of these values from other data, such as a file path, replace characters like `/` and `.` and keep the result within 64 characters.